Suppose you rotated your encryption key and later rolled back or restored self-hosted Claude Managed Agents. The old server may need the keys from that rotation before it works again. On Docker Compose, you set the key variables in the old release's `.env`. On Kubernetes, they belong in the Secret named `cma-server-keys`. Start the old server once they are in place. The log line that calls for this fix is `sealed under a different encryption key`.